An archive digitizing antique maps sends huge scans to Claude, each embedded in an image block that sets `"oversized_image": "error"`. The developer assumed that the step measuring a request's size always returns a number, so only the real call has error handling. One scan crashed the batch before any message was created.

Token counting on the Claude API explains the crash. The `messages/count_tokens` endpoint honors that setting: an embedded image block with `"oversized_image": "error"` is rejected at count time exactly as the Messages API would reject it.

The counting step therefore needs the same error handling as the message call. A rejection there also tells the developer how the Messages API would treat that scan, so the batch can set it aside before sending. The scans must be base64 to be counted, because `url` and `file` image sources return an `invalid_request_error`.